**Q: Is there any job left for an LLM judge once my Claude agent eval scores pull requests with scripts?**

Yes, a narrow one. For an agent that acts on an environment, programmatic checks of the end state carry the score: passing tests, a diff that applies, expected values in place. Some qualities are matters of taste that no such check can see, such as how readable the code is, how minimal the diff is, and how good the PR description is. For those, layer a judge on top, either a rubric judge that scores against written criteria or a pairwise judge that compares two outputs. Keep the judge to those dimensions and leave everything a script can verify to the script.